**Is the agent toolset in Claude Managed Agents all-or-nothing? A colleague told me that adding it means web search comes along whether we like it or not.**

Your colleague is mistaken, because individual tools can be switched off. The toolset is one entry in the agent's `tools` array. It accepts a `default_config` carrying a default permission policy, and a `configs` list with per-tool switches. This TypeScript entry, passed to `client.beta.agents.create()`, disables both web tools:

```ts
tools: [
  {
    type: "agent_toolset_20260401",
    default_config: { permission_policy: { type: "auto" } },
    configs: [
      { name: "web_fetch", enabled: false },
      { name: "web_search", enabled: false },
    ],
  },
],
```

Each item in `configs` names one tool and sets `enabled`. Here the default permission policy is `auto`, and `web_fetch` and `web_search` are turned off.